**We're on Claude Platform on AWS. Do I still send the archive request for an agent to api.anthropic.com?**

No, Claude Platform on AWS has its own regional host. To archive a Managed Agents agent there with the beta Archive Agent endpoint, send a POST to this URL:

```
https://aws-external-anthropic.$AWS_REGION.api.aws/v1/agents/$AGENT_ID/archive
```

The path after the host is the same `/v1/agents/{agent_id}/archive` that the Claude API uses. The AWS example sends three Anthropic headers:

```
anthropic-version: 2026-10-21
anthropic-beta: managed-agents-2026-04-01
anthropic-workspace-id: $ANTHROPIC_AWS_WORKSPACE_ID
```

The workspace ID travels as a header in this setup, and the region goes into the hostname. Authentication in that example is AWS SigV4 signing with AWS credentials.